A team that plans its spending in euros still has to express the cap on a Claude Managed Agents session in US dollars, since no other currency is supported. The session budget records the currency as an uppercase ISO-4217 code, so the value is `USD`, placed in `max_list_cost.currency`. The budget's kind offers no choice either: its `type` field always reads `"limit"`.